# Which `/eval-builder` run fits the task?

Claude Code's `/eval-builder` command tests two things: the `/code-review` command together with its `REVIEW.md` rules, and custom classifiers for Claude Approvals. It is in public beta and requires a Claude subscription rather than an API key, Claude Code v2.1.346 or later, telemetry on, and a full Git clone with bug fixes or reverts in its history. It is unavailable to organizations with HIPAA enabled.

| Your situation | What to run | What you do |
|---|---|---|
| You just fixed another bug | `/eval-builder` | Have Claude add the pull request that introduced the bug to the saved test set |
| You have a review rule in mind | `/eval-builder` | Add it to the root `REVIEW.md`, creating the file if needed, then rerun the eval |
| You want a rule but have none drafted | `/eval-builder` | Ask Claude to suggest one, then rerun the eval |
| You're about to merge a custom classifier | `/eval-builder classifier` plus its name | State the expected answer for each past pull request |

**Choose the plain command** when the question is which known bugs `/code-review` catches. These evals need a session model other than Claude Opus 5, such as Claude Opus 5.5, and Git Bash on native Windows. Test every rule this way before merging it.

**Choose classifier mode** when the question is whether a classifier answers correctly. Type it at the Claude Code prompt in the terminal:

```text
/eval-builder classifier change_risk
```

The classifier qualifies only if its `outputs` key uses `criteria` or `ordinal` types. Claude helps select the past pull requests, you provide the answers, and the eval runs the classifier over them and reports how many it got right.